"Which line of my deploy script turns this on?" asks a developer at a furniture maker. Her product-description generator runs on Google Cloud, and she wants it to reach the Claude API with short-lived tokens rather than a stored secret. She isn't an admin of her company's organization.

The feature she wants is Workload Identity Federation (WIF), and its setup starts with someone else: an organization admin configures WIF in the Claude Console. WIF relies on an identity provider, a service that gives a workload a signed token saying what it is, and the setup follows the guide for the provider in use. A GitHub Actions workflow follows the guide "Use WIF with GitHub Actions", while her service needs the one for its own provider. Her next step is to ask an admin to do the setup for Google Cloud.